Black Diamond, a plugin in the Claude marketplace for advisors' client, portfolio, and performance data, does more than look up records. Its listing says users can find rebalancing opportunities and tax loss harvesting opportunities. It also says they can launch rebalance sessions and run client reports on demand.